Hoping to pin a marathon-training app to a fixed version of Claude, a developer appended today's date to the model name, on the hunch that such a name must exist. Runners now see an error message instead of a workout plan.

On the Claude API, an incorrect model ID causes an API error, so an ID must never be guessed or constructed. The request needs the exact published ID, and the alias is preferred wherever a model has one. For Claude Opus 4.8 the alias is `claude-opus-4-8`.

The latest information comes from the Models Overview page or from the Models API. The Python SDK can print the real IDs:

```python
for m in client.models.list():
    print(m.id, m.display_name)
```

The developer finds the wanted model by its `display_name`, the human-readable name, and copies the matching `id` into the app's configuration unchanged.